**A successful result with no work done**

Rosa administers an internal assistant built on the TypeScript Agent SDK. A `UserPromptSubmit` hook rejects off-topic prompts, yet the app marks rejected prompts as completed and never tells users why nothing happened.

The result's shape causes the confusion. When a `UserPromptSubmit` hook blocks a message that starts its own turn, or stops it with `continue: false`, the application receives a success result with `is_error: false` and `num_turns: 0`. Checking `is_error` won't reveal the rejection, and the result has no `terminal_reason` field to inspect.

The explanation sits in the `result` field, which holds the block message or stop message. The result also echoes the message's `uuid` in `user_message_uuid` as other results do, so Rosa's app can display that text beside the rejected prompt. Messages blocked while another turn is running follow different rules.